**Q: Experienced with OAuth, new to Zoom Rivet. Does it matter which receiver I pick if I'm doing User OAuth, say on AWS Lambda?**

It matters. According to the Rivet SDK skill in the partner-built Zoom plugin for Claude (GitHub repository anthropics/knowledge-work-plugins), User OAuth behavior in Zoom Rivet depends on the receiver you choose. The receiver is set through the options passed when a module client is instantiated, and `client.start()` bootstraps it. The skill singles out `AwsLambdaReceiver`, stating that its limitations must be handled explicitly. It also suggests recording `receiver_type` next to `auth_flows` in a local compatibility table, along with `rivet_version` and `modules_used`.